`call` is the method where a tool does its work in the Anthropic Ruby SDK. It belongs to a class that inherits from `Anthropic::BaseTool` and names its input class with `input_schema`. That input class inherits from `Anthropic::BaseModel` and lists fields with `required`. Inside `call`, each field is read from the argument by name.

```ruby
class CalculatorInput < Anthropic::BaseModel
  required :lhs, Float
  required :rhs, Float
  required :operator, Anthropic::InputSchema::EnumOf[:+, :-, :*, :/]
end

class Calculator < Anthropic::BaseTool
  input_schema CalculatorInput

  def call(expr)
    case expr.operator
    when :+ then expr.lhs + expr.rhs
    when :- then expr.lhs - expr.rhs
    when :* then expr.lhs * expr.rhs
    when :/ then expr.lhs / expr.rhs
    else raise ArgumentError, "Unsupported operator: #{expr.operator}"
    end
  end
end
```